One reply in a long Claude Code transcript looks odd to Marcus, a backend developer, and he wants the exact request and response behind it. So far he has been opening saved JSON files one by one and comparing modification times.

Claude Code v2.1.274 or later keeps an index for this lookup. Marcus sets `OTEL_LOG_RAW_API_BODIES=file:<dir>`, the telemetry setting that writes raw API bodies to files, and then reads `<dir>/index.jsonl`.

```bash
export OTEL_LOG_RAW_API_BODIES=file:/tmp/bodies
claude
# after the session
cat /tmp/bodies/index.jsonl
```

For each response it logs, Claude Code appends one JSON line to that file. A line has the fields `timestamp`, `session_id`, `query_source`, `model`, `request_id`, `message_id`, `message_uuid`, `request_file` and `response_file`. Marcus finds the line for his transcript message and opens the two files named in `request_file` and `response_file`.